An internal gateway at an insurance-quoting firm loads its throttles over raw HTTP at startup. After someone added `limit=5` to the URL, several model groups vanished from its table.

Both list endpoints of Claude Platform's Rate Limits API (organization and workspace, each requiring Admin API credentials) accept optional `limit` and `page` query parameters and return a `next_page` field. `limit` ranges from 1 to 1,000. When it is omitted, the response holds every remaining entry and `next_page` is `null`, which is why the gateway worked before.

When `limit` cuts the list short, `next_page` contains a cursor. The gateway passes that cursor as `page` on the next request, repeating the same filters, such as `group_type`. It keeps looping on `next_page` until the field is `null`, and at that point it has every entry.